**Deciding what to store in a model dropdown**

An admin screen for a customer-survey analysis tool needs a dropdown of Claude models. The developer building it hesitates over what string to save for each choice, because teammates describe model names in different ways and she can't tell which kinds of name exist.

Naming on Claude Platform involves three things: model IDs, aliases, and pinned snapshots. The "Model IDs and versioning" page explains how each one works, at platform.claude.com/docs/en/about-claude/models/model-ids-and-versions, and reading it first lets her choose with the definitions in front of her.

The platform matters too. Claude Fable 5's model ID is `claude-fable-5` on the Claude API, Microsoft Foundry, Claude Platform on AWS, and Claude Models on Google Cloud (both Google managed and Anthropic managed). On Amazon Bedrock it is `anthropic.claude-fable-5`, and on Amazon Bedrock (bedrock-runtime) it is `global.anthropic.claude-fable-5`.